**Q: My tools finish at different times. Can I send each output back to Claude the moment it's ready, and how would Claude know which output belongs to which call?**

Hold the outputs until you can send them as a group. Whether you ran Claude's parallel tool calls concurrently, sequentially or in a mix, the Claude API expects one `tool_result` block for every `tool_use` block, all together in the next user message.

The pairing comes from `tool_use_id`: each result carries the `id` of the call it answers.

```json
{
  "role": "user",
  "content": [
    {"type": "tool_result", "tool_use_id": "toolu_01", "content": "New York: 45°F, clear skies"},
    {"type": "tool_result", "tool_use_id": "toolu_02", "content": "5:30 PM EST"}
  ]
}
```

For slow custom tools, the optional async tools feature lets a `tool_result` in that message have `status: "running"`, with the output following in later messages.